Oskar's team vets every third-party chart before it touches their Kubernetes cluster. He wants to read the resources that would connect Claude to internal MCP (Model Context Protocol) servers, but he doesn't want to hand over a real credential just to look.

The MCP Tunnels (private beta) Helm chart can be rendered with a placeholder. The chart requires `api.token` to render, but `helm template` does not call the API, so any placeholder works:

```shell
helm template mcp-tunnel \
oci://us-docker.pkg.dev/anthropic-public-registry/charts/mcp-tunnel \
--version 0.1.0 \
-n mcp-tunnel \
-f values.yaml \
--set api.token=placeholder > rendered.yaml
```

Oskar then reviews `rendered.yaml` by his organization's practices for vetting third-party manifests before installing.